**Must `/memories` be a real folder at my filesystem root?**

*Claude's memory tool keeps asking for paths like `/memories/refund_policies.xml`. I keep my app's data in a database, so do I have to create a literal `/memories` directory on the server?*

No. With the Claude API's memory tool, `/memories` is a path prefix. Your handler, the application code that executes Claude's memory requests, maps that prefix onto real storage. A per-user directory is one possible mapping, and keys in a database are another. In your case, the handler could translate `/memories/refund_policies.xml` into a database key and return the stored value when Claude views that path. Whichever mapping you choose, keep every memory operation restricted to `/memories` for security.